Anthropic reaches your Amazon S3 bucket through roles that you create in your own cloud account. Two tasks come earlier than the roles: first, changing your cloud organization's policies to permit access from select external accounts, and second, creating the bucket and the encryption key that goes with it. With policies, bucket and key, and roles in place, you are ready to connect the bucket in the Claude Console as customer-owned storage for Enterprise Frontier Safeguards (EFS), which is in beta.